# How to Prepare a Multi-Agent Implementation

A multi-agent system splits a task among several specialized AI agents. Anthropic's guide "Building Effective AI Agents" makes a case for such systems, arguing that intelligence reaches a threshold where "multi-agent systems become a vital way to scale performance" because, much as in human organizations, "groups of agents can accomplish far more" than individuals. The same guide warns that this power brings proportional complexity in both architecture and operational cost. The steps below draw on its implementation advice.

1. **State the goal.** Begin by defining clearly what the system is supposed to accomplish.
2. **Test the business case.** These architectures consume tokens rapidly, so the task's business value has to justify the added cost.
3. **Build the simplest thing that works.** The first solution should be the least complex one that meets the requirements.
4. **Design for modularity and scalability from the start.** That foundation matters later, when new capabilities are added or existing ones are scaled.
5. **Scale effort to the request.** Simple queries should not trigger expensive multi-agent workflows.
6. **Implement tracing for the whole system.** Traditional debugging fails because agents make dynamic decisions and are non-deterministic between runs, and decisions multiply as agents are added. Traces need to capture agent decision patterns and interaction structures as well as the behavior of individual agents, so that root causes can be diagnosed when coordination fails.

On the last step the guide's warning is strong. Without comprehensive observability into how agents communicate, delegate tasks and synthesize results, debugging becomes nearly impossible once emergent behaviors arise from complex interactions among agents.